**Context isolation in multiagent sessions**

Context isolation, in a Claude Managed Agents (beta) multiagent session, means that each agent works in a session thread of its own. A session thread is an event stream that carries a separate conversation history, and each agent keeps its own. The isolation stops at context. The sandbox, the filesystem and the vault credentials are not divided up, and every agent in the session shares the same three.